The 5-series, meaning current Claude models whose version begins with 5, has 13 members. Fable contributes 5.2, 5.1 and 5, and Mythos the same three versions. Opus and Sonnet each contribute 5.6, 5.5 and 5, and Claude Haiku 5.5 completes the set. All 13 are Active on the Claude API with a 1M-token context window and a 128K-token max output. The three Mythos models are limited to verified organizations.